**Seeing when the agent wants your own function**

Priya builds a warehouse assistant and has given her agent a stock-lookup function that runs on her own server. She needs to know when the agent wants it called, and with which arguments.

Claude Managed Agents (beta) records this as a session event. Whenever the agent calls a custom tool, meaning one whose result the client supplies, the session emits `agent.custom_tool_use`. Priya can list just those events:

```
GET /v1/sessions/{session_id}/events?types[]=agent.custom_tool_use
```

Each event carries `id`, `name` (which custom tool is being called), `input` (the parameters for the call) and `processed_at` (a date-time timestamp). Three more fields are optional: `evaluated_permission`, `evaluation` and `session_thread_id`. Before running anything she checks `evaluated_permission`, the server's permission decision for the call, because some calls are not hers to run.